Spam screening for a community gardening forum runs on Claude Haiku 5.5. Now and then a post is declined, so the developer tries naming backup models in the request and gets a 400 error. Switching to the setting below removes the error, yet declined posts stay declined.

```json
{"fallbacks": "default"}
```

Both results are expected. Claude Haiku 5.5 has no server-side fallback, the feature in which the API retries a refused request on another model, and it has no permitted fallback models. A `fallbacks` list returns a 400 error, and `"default"` retries nothing.

The remaining route is a retry in the forum's own code, which can target any model because it carries no credit token. Haiku 5.5 has no fallback credit either, so that retry pays the full price of writing the other model's cache.